**A 200-word target and a firm backstop**

If advice should stay under 200 words, ask the advisor model for about 160, because a requested length is only a soft constraint and roughly 80 percent of the real ceiling leaves margin. Such a request encourages brevity and carries no risk of cutting a thought in half, but it guarantees nothing. A guarantee for cost or latency requires the hard ceiling, used alone or alongside the prompt: `max_tokens` on the definition of the beta advisor tool (`advisor_20260301`) in the Claude Messages API.